Telling chronic noise from a new problem is a question that comes up when an observability alert is firing or fired recently. Claude can make that decision as part of an investigation that also locates the firing and replays the value the alert evaluated. In the LaunchDarkly plugin, the skill that carries out this investigation is called `alert-investigation`.